Shadow AI is the term that Anthropic's guide "Zero Trust for AI agents" uses for employees adopting or using LLM (large language model) tools without IT awareness or approval. The guide calls it a particular risk, because such use bypasses every control in the guide's Zero Trust framework. Addressing Shadow AI is part of the governance policies at Foundation, the guide's entry tier.